Pay ranges in job postings, the enforceability of non-competes and the timing of final pay can all depend on the state. A growing list of states requires the ranges (pay transparency), some states will not enforce non-competes, and final pay timing varies widely. These are claims from the jurisdictional variance table in Anthropic's `policy-drafting` skill, which belongs to the employment-legal plugin in anthropics/claude-for-legal and refers to the hiring-review skill for non-competes.